The Claude Tag Google connector, which an admin adds for Drive, Calendar, or Gmail, works by calling Google's HTTP APIs. It is separate from the personal claude.ai connectors that members set up for themselves. A member's own Google connector applies in one-to-one DMs. Claude can also use that personal connector in a channel, but just for that member's own tasks and after the member has allowed it.